**Q: I never turned on Claude in Chrome for our Team plan, so I assume nobody can use it until I opt in. Right?**

No, the default runs the other way. On Team plans, the Claude in Chrome browser extension is enabled by default, so it is available to your users without any action from you. If you prefer that users not have access, an owner can disable it. Sign in to Claude with an Owner or Primary Owner account, open Organization settings > Claude in Chrome, and turn off the **Enable for your team** toggle. That toggle applies to the entire organization.